**Troubleshooting: Claude API cost figures that look wrong in a TypeScript app**

**Symptom: caching is enabled, yet the first call was no cheaper.** This is expected. Prompt caching reduces the price of context that repeats across requests, so the first request is charged in full. Compare later requests instead, and remember that the uncached part of the prompt gets no reduction. A request with automatic caching looks like this:

```typescript
const response = await client.messages.create({
  model: "claude-opus-5-6",
  max_tokens: 16000,
  cache_control: { type: "ephemeral" },
  system: largeDocumentText,
  messages: [{ role: "user", content: "Summarize the key points" }],
});
```

Here `largeDocumentText` is a string holding the reused document.

**Symptom: the advance estimate is far too large or too small.** Check the multiplier. An input estimate is the token count times the price of one token, and `claude-opus-5-6` costs $4 per 1M input tokens, which is `0.000004` each. A misplaced zero shifts the result tenfold.

```typescript
const countResponse = await client.messages.countTokens({
  model: "claude-opus-5-6",
  messages: messages,
  system: system,
});

const estimatedInputCost = countResponse.input_tokens * 0.000004;
console.log(`Estimated input cost: $${estimatedInputCost.toFixed(4)}`);
```

Confirm as well that `messages` and `system` hold the same content that the real request will carry, and that the value comes from the `input_tokens` field of the `countTokens` result. The `toFixed(4)` call keeps four decimal places, which leaves fractions of a cent visible.